**Stepping through Session history in Claude Code for VS Code**

You can move from the current Claude Code conversation to its neighbor in Session history by running a command in the VS Code extension. Two conditions must hold: Claude Code is at v2.1.339 or newer, and **New Look**, the setting that changes the chat panel and sessions list design, is turned on. Moving down one session is the Next Session command, moving up is Previous Session, and neither has a keyboard shortcut.